The FactSet connector is an MCP connector for Claude, one of two new ones that Anthropic announced to give Claude direct access to institutional data platforms. It brings four kinds of content into Claude: real-time market data, fundamental analysis, earnings estimates and research insights. Anthropic describes its purpose as enhancing users' financial analysis and investment research workflows.